**We pin every dependency. How do I pin the built-in tools of Claude Managed Agents so a release six months out gets the same set?**

The toolset's name already does that. `agent_toolset_20260401` is a versioned, static resource, and the `_20260401` suffix identifies the version:

```json
{ "type": "agent_toolset_20260401" }
```

The tools behind that name are not changed in place. When the underlying tools change, a new toolset version is created, so a configuration that names this version tells you exactly what the agent gets. Treat the full string as you would a pinned version number in a lockfile: keep it in your config exactly as written, suffix included.